# Four levels of support, illustrated on Claude Models on Google Cloud (Anthropic managed)

Claude Platform features are described as generally available, in beta, not supported or unconfirmed. The Anthropic-operated platform on Google Cloud has examples of each.

*Generally available* features work, though they may carry platform rules. The data residency parameter `inference_geo` is one. Its default is `"global"`. US-only inference needs `"us"` on each request and costs 1.1x the price, and the workspace's geo settings are read-only here.

*Beta* features are usable, often on a fixed set of models. Per-message `effort`, set through a system message's `output_config`, is in beta here for Claude Opus 5, Claude Opus 5.5, Claude Opus 5.6, Claude Sonnet 5.5, Claude Sonnet 5.6, Claude Haiku 5.5, Claude Fable 5.1, Claude Fable 5.2, Claude Mythos 5.1 and Claude Mythos 5.2. Server-side `fallbacks` is also in beta, the `"default"` form on Claude Sonnet 5.5 included. Should the API reject `fallbacks`, remove the field and use `BetaRefusalFallbackMiddleware` from the SDK.

*Not supported* means a design has to do without the feature on this platform. MCP tunnels fall in this group.

*Unconfirmed* means not verified either way, which is different from "no". Thinking block-binding controls and Managed Agents webhooks have this status here. Check whether the feature's documentation page names this platform. If it does not, treat the feature as unconfirmed and test it before relying on it.

One feature is conditional: OpenTelemetry tracing of API spans (destinations) counts as available only when the API tracing documentation page names this platform.